**Q: Which plan do we need for Claude Ship?**

Your organization needs a Team or Enterprise plan. Claude Ship, the set of agents that review, fix, and check approvals on GitHub pull requests, is offered on those two plans. Its three agents are at different stages: Code Review is generally available, and PR Steward and Claude Approvals are in public beta.

Being on the right plan isn't the only condition. The agents aren't available to organizations that have Zero Data Retention enabled, the HIPAA configuration applied, or customer-managed encryption keys, and Claude Approvals has further limits of its own. Each agent is billed on token usage through your organization's usage credits, separately from the usage included in your plan.